**One box labelled "training"**

A developer at a sailing school is drawing a slide on how the Claude-based lesson assistant came to be. Her draft has a single box marked "training", and an instructor asks what happened inside it.

The box should be split, because the stages do different jobs. Pretraining comes first: a language model is trained on a large corpus of text that carries no labels. Two refinements follow. Fine-tuning trains the pretrained model further on additional data. RLHF, reinforcement learning from human feedback, trains it to behave in ways consistent with human preferences. Their shared purpose is to make the pretrained model more useful across a wide range of tasks.

Her corrected slide places pretraining at the start and shows fine-tuning and RLHF after it. Claude rests on a large language model that went through both refinements.